Inference hooks, a security feature for Claude Enterprise organizations, pass each governed prompt to an AI security server. That server is operated by the organization itself or by the organization's security vendor. After sending the prompt, the hook waits for the server's verdict, which is either allow or deny, and inference does not start until that verdict has come back.